A `subject_prefix` of `repo:your-org/*`, used alone in a Workload Identity Federation (WIF) rule for GitHub Actions, matches every repository in the GitHub organization. Without a `ref` constraint it also matches `pull_request` runs triggered from forks. Anyone able to open a pull request against a matching repository could then obtain a federated Anthropic token for the Claude API. Lock the rule's `match` block to the narrowest scope that fits the use case.